# How to enable every skill in a Python Agent SDK session

This procedure starts a Claude Agent SDK session in Python in which Claude can invoke all the Agent Skills (`SKILL.md` packages of instructions) that the SDK finds on disk.

**Step 1: pick the right place to run.** The code sets `cwd` to the process's working directory. Launch it from a project that has a `.claude/skills/` directory, either in the current directory or in any parent up to the repository root.

**Step 2: write the session.**

```python
import asyncio
import os

from claude_agent_sdk import query, ClaudeAgentOptions


async def main():
    options = ClaudeAgentOptions(
        cwd=os.getcwd(),
        setting_sources=["user", "project"],
        skills="all",
        allowed_tools=["Read", "Write", "Bash"],
    )

    async for message in query(
        prompt="Help me process this PDF document", options=options
    ):
        print(message)


asyncio.run(main())
```

**Step 3: check what each option does.** `setting_sources` loads skills from the filesystem. `allowed_tools` pre-approves Read, Write and Bash, the tools that skills commonly need. `skills` decides which skills Claude may invoke in the main conversation, and it accepts three kinds of value: `"all"` opens every discovered skill, a list of names opens just those, and `[]` opens none.

**Step 4: leave the skills out of the allowed tools.** No skill names appear in `allowed_tools` above, and none are needed. Setting `skills` makes the SDK add the enabled skills to the allowed tools automatically.

**Step 5: watch for an explicit `tools` list.** The example doesn't pass one. If you add a `tools` list later, put `"Skill"` in it so that Claude can still invoke skills.